**Does the Beta badge tell me which leak procedure my MCP tunnel needs?**

*Our MCP tunnel in claude.ai has a **Beta** badge and a credential leaked. So I follow the "beta tunnel" steps, right?*

Not necessarily. The badge sends you to the research preview guidance, but it doesn't pick the procedure. For a research preview tunnel in claude.ai, go by the banner or token on the tunnel's page. A banner saying "This is a beta tunnel" leads to steps that archive the tunnel permanently. A page that says "Use connect tokens for this tunnel" or shows a **Beta token** has a different set of steps. Have an Owner open the page from **Organization settings > Tunnels** and read what it displays before acting.